Community leaders, under the Code of Conduct of anthropics/claude-tag-plugins, are responsible for clarifying and enforcing the standards of acceptable behavior. They take appropriate and fair corrective action in response to behavior they deem inappropriate, threatening, offensive or harmful. Leaders have both the right and the responsibility to remove, edit or reject comments, commits, code, wiki edits, issues and other contributions that are not aligned with the Code. When it is appropriate, they communicate the reasons for their moderation decisions.